**Q: Taking a customer off EFS is just a routing change on our side, right? Flip the workspace and done?**

Rerouting is the last of three steps. To move a customer's traffic off Enterprise Frontier Safeguards (EFS) on Claude Platform, work in this order:

1. Check how to serve customers without EFS. The workspace without EFS isn't a guaranteed fallback, because it can also refuse the customer's requests once their approval ends.
2. If the customer holds their own bucket, ask them before you move anything.
3. Send their requests through the workspace without EFS, still including their user profile ID.

A customer who is moving to zero data retention (ZDR) gets a different destination in step 3: the workspace for ZDR traffic, unless the rules for stopping ZDR apply.